**How to review spend limit increase requests with the Claude platform's organization API**

A spend limit caps metered spend, and the organization API has endpoints for reading and deciding requests to increase one.

1. List the requests. They come back most recent first.

```
GET /v1/organizations/spend_limit_increase_requests
```

2. Retrieve the single request you want to examine, using its ID in the path.

```
GET /v1/organizations/spend_limit_increase_requests/{spend_limit_increase_request_id}
```

3. Check where members stand now. The effective-limit report lists each member's effective spend limit and period-to-date spend, and each per-member row is a `SpendSummary` object.

```
GET /v1/organizations/spend_limits/effective
```

4. Decide. A pending request is approved or denied with a `POST` to one of two paths that differ only in their last segment.

```
POST /v1/organizations/spend_limit_increase_requests/{spend_limit_increase_request_id}/approve
POST /v1/organizations/spend_limit_increase_requests/{spend_limit_increase_request_id}/deny
```

Both of these `POST` endpoints act on requests that are pending.

A request can also be approved automatically. When a Claude Enterprise member's spend-limit increase request is approved in that way, an automatic raise, represented by a `SpendLimitAutoRaise` object, is set on the member's per-user limit. That raise has an `expires_at` time, and Anthropic reverts the limit some time after it passes. The revert does not happen if the limit is set to a different amount first.